**Q: How do I see who signed in to Claude with a Google account?**

Query the Claude Compliance API's activity feed for `social_login_succeeded`. That activity is recorded when a user successfully signs in through a social identity provider, which means Google, Apple, or Microsoft.

```
GET /v1/compliance/activities?activity_types[]=social_login_succeeded
```

Every such record has a `provider` field with one of four values: `"apple"`, `"google"`, `"microsoft"` or `"unspecified"`. Keep the records whose `provider` is `"google"` to get the Google sign-ins. The results are paginated, and a page can hold fewer than `limit` activities while `has_more` is `true`, so continue requesting pages until `has_more` comes back `false`.